A Claude Tag session loads at most 200 plugins, counted across all of its Bundles together. Once it reaches that number, it loads no more. Splitting plugins among several Bundles through the Claude Tag API (beta, Claude Enterprise organizations only) therefore doesn't give the session a higher total, because the count is per session, not per Bundle.